**Someone started a Cowork session from their phone. Where's the transcript in the Compliance API?**

*I'd assumed all Cowork sessions came from the local session endpoints.*

Only Cowork sessions on users' machines do. One started on claude.ai web or mobile is a remote session, so use the remote session endpoints. They return transcripts for:

- Cowork sessions started on claude.ai web or mobile.
- Claude Tag sessions started in Slack.
- Sessions in the new projects experience, wherever they run.

Remote sessions run in the cloud in Anthropic-managed environments, and Claude Tag sessions can also run on a self-hosted runner pool. These endpoints serve Claude Enterprise data only and require a Compliance Access Key with the relevant scope.